`update()` on `client.organization.workspaces.rate_limits` in the Anthropic Python SDK takes a `rate_limit_id` first, then `workspace_id` and `limits`. One call to this Rate Limits API method can set an override and clear another. It returns the group's entry, and each item in `entry.limits` has a `type` and a `value`.

```python
import anthropic

client = anthropic.Anthropic()

entry = client.organization.workspaces.rate_limits.update(
    "rlt_01NwFawrTvAijwqn8AjKVBPS",
    workspace_id="wrkspc_01JwQvzr7rXLA5AGx3HKfFUJ",
    limits=[
        {"type": "requests_per_minute", "value": 2000},
        {"type": "input_tokens_per_minute", "value": None},
    ],
)

for limit in entry.limits:
    print(f"{limit.type}: {limit.value}")
```

Admin API credentials are required, and Claude Platform on AWS isn't supported.